**What fields come back after updating a telemetry destination in the Claude API?**

`POST /v1/organizations/telemetry_destinations/{destination_id}` returns a `TelemetryDestination` object describing the OpenTelemetry destination. The example 200 response has these fields:

- `id`, `created_at`, `updated_at`, and `type`, whose value is `"telemetry_destination"`
- `display_name`, `endpoint_url` and `header_names`, a list of strings
- `state`, shown as `{"type": "enabled"}`, and `workspaces`, shown as `{"type": "all"}`
- `traces`, with `content_mode`, `enabled`, `endpoint_url` and `max_content_bytes`
- `delivery_health.traces`, with `last_error`, `last_error_at` and `last_success_at`

Headers appear in that response only as `header_names`, without their values.